**Q: We have an IP allowlist, so is it harmless if the inference token from a self-hosted session lands in our logs?**

No. In Claude Code self-hosted environments (public beta, Team and Enterprise plans), `CLAUDE_CODE_OAUTH_TOKEN` is the OAuth access token the child process uses for model inference, lasting about 30 minutes. Don't rely on your organization's IP allowlist to bound its use. Treat it as a bearer credential that stays usable for roughly 30 minutes if leaked: don't log it, write it to disk, or forward it outside the session container.

The runner re-mints it before expiry and delivers the rotation over the child's stdin, so a wrapper that doesn't keep stdin attached sees only the initial value. Behind a self-hosted Agent Proxy, it's a token that works only through the proxy, unless the runner registers directly.